# Support thread: four failures after a week of Claude Tag domain changes

An admin at a Claude Enterprise organization manages Bundles (domain entries and credentials) through the beta Claude Tag API. The environment is hosted by Anthropic, and Agent Proxy applies the entries.

**Admin:** I blocked only `DELETE` on `storage.example.com`. Now a CLI that pins certificates fails on reads.

**Engineer:** A block on some methods or paths makes Agent Proxy decrypt requests to the rest of that host, and decryption breaks certificate pinning and client certificates. Such a block is also less dependable, because the service might offer deletion through another method or path. Block the whole host when you can.

**Admin:** Second, I allowed `ghcr.io`, and the token that Claude puts in its header seems to vanish.

**Engineer:** Hosts named in an allow entry are decrypted as well. On some Anthropic and GitHub hosts, `ghcr.io` among them, the proxy also removes an `Authorization` header that Claude sets itself.

**Admin:** Third, I added a block entry to stop Git pushes to GitHub, and pushes continue.

**Engineer:** Domain entries neither allow nor block Git operations or API requests on GitHub in your environment. Change the repositories that Claude can use.

**Admin:** Last, one channel calls our ticketing host without the credential that lives in the workspace Bundle.

**Engineer:** Check whether it has channel-only access. Such a channel can't use credentials from its workspace or a wider level. If an allow entry matches the same request as a credential, the request can leave that channel with no credential attached.